A DevOps engineer wants an automated assistant inside his team's Zoom chat that announces deployments, revises its own post when a status changes, and takes the post down if a release is cancelled.

The Zoom plugin for Claude (anthropics/knowledge-work-plugins) lists Zoom's classic OAuth scopes, the permissions an app asks for, and the one meant for this is `imchat:bot`: "Enable Chatbot within Zoom Team Chat Client". Four APIs are associated with it. Send Chatbot messages handles the announcement, Edit a Chatbot message handles the status change, and Delete a Chatbot message handles the removal. The fourth is Link Unfurls. He adds `imchat:bot` to the app's scopes and maps each deployment event to the matching Chatbot API.